**Listing memory versions with AWS credentials**

With an AWS access key ID, a secret access key and a session token, curl can sign a request for a memory store's history on Claude Platform on AWS. The key pair goes to `--user`, and the token goes in the `x-amz-security-token` header. The example for the beta List Memory Versions endpoint has no bearer token. The signing scheme, switched on by `--aws-sigv4`, is AWS SigV4.

```bash
curl https://aws-external-anthropic.$AWS_REGION.api.aws/v1/memory_stores/$MEMORY_STORE_ID/memory_versions \
    -H 'anthropic-version: 2026-10-21' \
    -H 'anthropic-beta: agent-memory-2026-07-22' \
    --aws-sigv4 "aws:amz:$AWS_REGION:aws-external-anthropic" \
    --user "$AWS_ACCESS_KEY_ID:$AWS_SECRET_ACCESS_KEY" \
    -H "x-amz-security-token: $AWS_SESSION_TOKEN" \
    -H "anthropic-workspace-id: $ANTHROPIC_AWS_WORKSPACE_ID"
```